Diego's mobile app repository lets Claude Code's sandboxed commands read a shared fonts folder, and his personal settings add a folder of mockups. Both worked together for weeks. After a settings change, the fonts folder became unreadable while the mockups stayed available, and he wants to know what dropped one rule but not the other.

Both rules are `sandbox.filesystem.allowRead` entries, which re-open reading inside blocked or hidden regions. Claude Code normally merges them across the settings files that the session loads. Two settings change that:

- `sandbox.filesystem.allowManagedReadPathsOnly`, a managed-only key, stops the merge so that only managed entries count.
- `permissions.blockReadsOutsideWorkingDirectories`, while it covers sandboxed commands, makes Claude Code exclude the entries from repository settings.

Diego's symptom fits the second, because only the repository's entry disappeared. The first would have removed his personal entry as well.